**Comparison: what the Claude Gateway Terraform module handles and what it leaves to the operator**

The Terraform module for Claude Gateway on Cloud Run, in `examples/gateway/gcp/terraform` of the anthropics/claude-code repository, provisions the service and its supporting resources. Several jobs remain with the people running it.

| Area | The module | The operator |
|---|---|---|
| Container image | It creates the Artifact Registry repo but does not build the image. | The operator runs the docker build and push. |
| Upgrades | It rolls no new revision on a re-apply under an unchanged tag. | The operator pushes under a new tag and bumps `image_tag`. |
| OAuth setup | It exposes `service_url` and `oauth_redirect_uri` through `terraform output`. | The operator registers the redirect URI on the Google OAuth client and makes `public_url` in `../gateway.yaml` match the host. |
| On-prem access | It provisions none of the private-access networking. | The operator or network team owns the Private Service Connect endpoint, the Cloud DNS private zone for `run.app` and the on-prem routing. |

The upgrade row follows from how Cloud Run treats tags. A tag is turned into a digest only at the moment a revision is created. If Terraform's `image` attribute stays the same, no revision is created, and the new gateway version is not deployed.

On-prem access is left out for an organizational reason: that networking is normally managed centrally in the network or hub project. Cloud Run does not create it either, and the module's README says to validate that it exists before depending on internal ingress, the module's default.